A recursive `$ref` is a reference cycle in a schema, such as a schema that refers to itself. A custom tool with one in its `input_schema` cannot be enabled for programmatic tool calling, the Claude API feature in which Claude's code calls tools from the code execution container. If the tool's `allowed_callers` lists a code execution tool version such as `code_execution_20260120`, the request fails with a `400 invalid_request_error` whose message contains `Circular $ref detected`. Direct tool calling accepts the same schema.